**A solo agent should stay solo after the upgrade**

Not every agent on the older `coordinator` type in Claude Managed Agents (beta) leads a team. One whose `agents` list contained only an advisor, a model consulted mid-turn, handles its tasks alone. To preserve that when changing types, turn off delegation and dynamic workflows explicitly, because members omitted from the update take their defaults. The resulting value of `multiagent` is `{"type": "multiagent_20261001", "advisor": {"type": "enabled", "model": ...}, "subagents": {"type": "disabled"}, "workflows": {"type": "disabled"}}`.